**Old Claude Code builds piling up on a laptop**

A graduate student, Tomasz, is short of disk space on his Mac and finds many Claude Code builds sitting in `~/.local/share/claude/versions/`. Months ago he replaced the `claude` command with a script of his own.

The script explains the pile. On macOS and Linux, the launcher is the file at `~/.local/bin/claude`, which the native installer normally maintains as a symlink. When a custom launcher occupies that path, Claude Code has no way to know which version the launcher depends on, so it retains every installed version on disk.

Tomasz can confirm the diagnosis with the read-only diagnostics command:

```bash
claude doctor
```

With a custom launcher in place, the output says that the launcher `was not created by the native installer`. Replacing his script with a symlink to an installed version hands the launcher back to Claude Code.